A new engineer named Tomás inherited an older Model Context Protocol (MCP) client. He noticed that it always performs an opening exchange with the server before fetching anything, and he wanted to know what that exchange accomplishes.

SEP-2575, an MCP proposal created on 2025-06-18, described the behavior of the protocol at that time. MCP required a mandatory 3-way initialization handshake before any resources could be exchanged. The handshake negotiated and established three groups of information:

1. The MCP protocol version
2. The server's capabilities and `serverInfo`
3. The client's capabilities and `clientInfo`

Tomás can use that list to find where the old client stores each value. SEP-2575 proposed removing this handshake and has since reached Final status. It is kept as a historical record, so before rewriting the client he checks the current MCP specification for the authoritative requirements.